**Values to keep from your key provider's setup**

Registering a customer-managed encryption key (CMEK) with the Claude Platform Admin API means pointing to a key that already exists, so the work begins at the provider. Create the key there and hold on to the values that the setup steps say to copy. The create call then asks for the key ARN if the provider is AWS KMS, the full key resource name if it is Google Cloud KMS, or the vault URI, key name, and tenant ID if it is Azure Key Vault.